**Decision guide: which part of the E2e plugin fits the task?**

A developer who adds E2e from the Claude plugin marketplace (claude.com/marketplace/plugins/e2e) gets a plugin whose stated purpose is to "Write, run and debug tests." It puts `e2e@0.26.1` into Claude's plugin cache and starts that package's MCP (Model Context Protocol) server. The marketplace listing's descriptions point to a different included item depending on the goal.

**Is the goal to create or fix end-to-end tests?** The item named `e2e` fits. It writes, migrates, runs and debugs such tests for four kinds of target: web, mobile, desktop and Electron. In doing so it combines `agent.act` goals with locator assertions.

**Is the goal to operate an app live?** The `e2e` item covers this too, driving apps over `e2e mcp`.

**Is the goal to let coding agents verify a particular app?** Here `create-verification-skill` applies. It builds on e2e to generate a feature map and a skill local to the project, named on the pattern `verify-<app>`. Any coding agent can then launch the app, perform a smoke doctor check, exercise features through `e2e mcp` or through tests, and keep evidence.

**Where will the plugin stop to ask?** The listing says E2e asks before writing config, skills, tests or reports. Tests and skills are both on that list, so a developer creating tests or generating a `verify-<app>` skill can expect a question before they are written. The listing makes the same commitment for two other actions, installing other tools and saving a telemetry ID.